**Q: `organization_id` is marked optional on List Plugin Marketplaces. So I can always skip it, or put in whichever org I like?**

Neither is quite true on `GET /v1/organizations/plugin_marketplaces`, part of the Claude API's beta Plugins API for Claude Enterprise organizations. A key that has no organization of its own can never skip the parameter: it must pass `organization_id` on every request.

Which values are allowed depends on the key. Only a `read:org_audit` or `read:compliance_org_data` key created for all of a parent organization's linked organizations can point at a child of that parent. Every other key, such as an Admin API key with just `read:plugins`, may pass only the ID of its own organization, and naming a different organization returns a 404.